Sampling parameters, meaning `temperature`, `top_p` and `top_k`, cause a 400 on Claude Opus 5.6, Claude Sonnet 5.6, Claude Opus 5.5, Claude Opus 5, Fable 5/5.1/5.2 and Opus 4.8/4.7. Sending any one of them is enough, and the fix is to delete it. Claude Sonnet 5.6 has an exception: before API version `2026-10-21` it can accept a default value. Claude Haiku 5.5 follows a different rule. It rejects a non-default `temperature` or `top_p` and any `top_k`, and on API version `2026-10-21` it rejects every value of all three.